When a credential or an identity is compromised, a customer in Anthropic's Cyber Verification Program needs the ability to shut it off within 24 hours. That capability is mandatory for holders of Red Team Access and for holders of Specialized Access, and it extends to any compromised credential or identity. Among the program's security requirements for those two access levels, this one is called Revocation.